`middleware::from_fn()` defines middleware in the Anthropic Rust SDK, which is in beta. Middleware is your own code that runs around each Claude API request, and logging is a typical use. The async closure receives `request` and `next`, sends the request onward with `next.run(request)`, and returns the response. The client builder's `middleware()` method registers it.

```rust
let log = middleware::from_fn(async |request, next| {
    let response = next.run(request).await?;
    println!("{}", response.status());
    Ok(response)
});
let client = ClientBuilder::from_env().middleware(log).build()?;
```